**Compliance Access Key scopes for the daily Security posture check**

A Compliance Access Key authorizes the daily check that compares stored attestation activities with current Security posture results in the Compliance API. The key must cover the organization being checked, and it needs one of two scope sets:

- `read:compliance_org_data` for the Security posture endpoint, plus `read:compliance_activities` for the Activity Feed.
- `read:org_audit`, which serves for both.